**We're running a drill: revoke Anthropic's access to our KMS key at 10:00 and restore it later. When should the webhooks land?**

Traffic decides that. The usual timings for encryption key events in organization webhooks (beta, Claude API) assume that each workspace using the customer-managed key gets about one Messages API request a minute.

At that rate, `external_key.failed` usually arrives within 30 minutes of someone disabling the key or removing Anthropic's access, so by 10:30 in your drill. Requests might still be succeeding when it shows up. `external_key.recovered` usually comes about 30 minutes after the key works again.

With less traffic, both take longer. Either event can also be missed, so these times aren't guarantees.